Budgets, automated bidding, target CPA, target ROAS and marginal efficiency in a Microsoft Ads account can all be assessed with no money spent. Automations.app provides that evaluation inside its Microsoft Ads Optimizer plugin for Claude, through the skill called microsoft-ads-budget-bidding.